**Q: I called `get_meeting_assets` on the Zoom MCP server once, months ago. I can safely hardcode the field names I remember, right?**

No. The zoom-mcp skill in the Zoom plugin for Claude warns against hardcoding exact field names without checking a current live response, so make a fresh call and inspect what comes back.

The call takes a `meetingId`, which can be a meeting ID or a UUID:

```text
get_meeting_assets
  meetingId: "MEETING_ID_OR_UUID"
```

The result is a meeting-linked asset bundle. According to the skill, in practice that bundle can include AI summary or recap-linked content, recording references, linked documents, and whiteboard links. The skill describes these as things the bundle can contain, without naming the fields that hold them.